# Operator questions about changing a Claude Desktop bootstrap deployment

A bootstrap server is the HTTPS endpoint that supplies each Claude Desktop user's configuration, including inference credentials.

**Can I revoke the old inference credential as soon as the server returns the new one?**
No. Leave the previous credential working until your fleet has relaunched, because a changed inference credential takes effect only after a restart.

**How long is that for machines that are running?**
At minimum, one re-check interval plus the relaunch window. By default `configRecheckIntervalMinutes` is 10 minutes and `relaunchEnforcementHours` is 24 hours, so plan for roughly a day. On Claude Desktop 20.12914.0 or later, unfinished work or a locked keychain can postpone the relaunch further, and about three days is the period to allow.

**What about machines that are switched off?**
No fixed duration covers them. Keep the previous credential valid until each one next launches.

**How do I stop a device from fetching without deleting its URL?**
Set `bootstrapEnabled` to `false`. This boolean has existed since version 1.10628.0 and defaults to `true`, which means the app fetches and applies settings from the bootstrap config URL at launch. Turned off, it skips the fetch, and the URL remains saved.

**Can my server send `bootstrapEnabled`, or a new `bootstrapUrl`, in its response?**
It can't change them that way. Claude Desktop ignores `bootstrapEnabled`, `bootstrapUrl`, `bootstrapOidc` and `bootstrapHeaders` when a bootstrap response contains them. Change them in the MDM profile or in the local configuration file, which are the only places where they can be set.